A travel company uses Claude to produce itinerary packets, and staff keep finding a missing section or a mismatched label only after a packet is finished. Their fix so far has been to read every packet by hand and send it back.

If the work is driven by an Agent Skill, a set of instructions whose main file is `SKILL.md` and which Claude loads when it becomes relevant, the check belongs inside those instructions. The common feedback-loop pattern is "run validator → fix errors → repeat." The Skill tells Claude to check its work, correct what the check finds, check again, and move on only once the check passes. The validator can be a script or a reference document that Claude reads and compares against. This loop greatly improves output quality, and it catches errors early, before the packet is finalized.